A `basic` credential in a Claude Tag Bundle sends a username and password with HTTP Basic authentication. Both `username` and `password` are required, and both are secret. Some services take their API key in `username`, and `password` can be an empty string. The type is managed through the Claude Tag API, a beta for Claude Enterprise organizations only.